**Q: Under EFS ZDR, is data truly stored nowhere? And do the eligibility ratings carry over to wherever we call Claude?**

Neither assumption is safe. Under Enterprise Frontier Safeguards zero data retention (EFS ZDR), which is in beta, "not stored" in Anthropic's feature eligibility tables means not stored by Anthropic. Sealed Safety Data goes to your own storage.

The scope is also narrower than you describe. For EFS ZDR, the tables cover `api.anthropic.com` only, so don't read their ratings as applying elsewhere. Timing matters too, because EFS ZDR applies only once your setup takes effect, not from the moment you begin configuring it. Separately, don't send protected health information (PHI) to a workspace that uses EFS.